**Q: Project returns 404 from the Compliance API, but there's no `claude_project_deleted` event in the Activity Feed. Bug?**

Not necessarily. When your organization's retention policy deletes a project, the Activity Feed records no `claude_project_deleted` activity for it. A project removed that way is gone without a matching deletion event, so the absence of the event doesn't show that the project survives.

The absence doesn't prove a retention deletion either. The same 404 `not_found_error` appears when the ID does not exist, and it can appear for an existing project because the Compliance API doesn't return every project in the new projects experience. Check the ID against recent `claude_project_created` activities as part of your reconciliation.